**Troubleshooting common frustrations with AI in research work**

Each entry below pairs a problem with the response taught in the Claude Academy course AI Fluency for Scientists (beta).

**The answers are generic.** The course's explanation is missing context: AIs tend to give generic answers unless they know about your work. Tell the AI about your research, methods and goals. If you find yourself repeating that briefing, make the context persist between sessions, which the course shows you how to do.

**The time savings stop when you leave your desk.** This is a property of chat. Because you direct every step, the AI saves time only while you are present. The course's material on working agentically teaches you to hand over a complete workflow instead. Its results are a tested skill that does part of your work as you would do it and an agent that reports on your field each week.

**You cannot tell whether an answer is right.** Change what you request. One of the course's stated outcomes is asking for answers you can check, with the code, assumptions and sources shown.

**You delegated a workflow but are unsure of the output.** Handing off the work is only half of what the course teaches here. It pairs delegation with testing whether you can trust the result.

**You want help with an analysis but do not want to share sensitive data.** The course teaches how to get help analyzing sensitive data without sharing that data.